More usage than a standard free Claude account allows, enough for everyday classroom work such as lesson planning, quizzes, and parent communication, is what a US K-12 teacher gains by verifying. Verification shifts the account to a no-cost Claude for Teams plan with terms written for educators and a data processing agreement, known as the Claude for Teachers plan. Joining through a district organization doesn't change the allowance, since the rolling five-hour limit and the weekly limit match those of an individual account.